Not everyone who refreshes a linked cloud account can sign in as an admin of the Claude Platform organization on it. Imagine that you click **Refresh** for a Google Cloud project in the Verification Portal, and the portal answers that the organization “is already managed under another Verification Portal profile”. An admin sign-in to that organization is one way to respond. The alternative, which doesn't depend on that sign-in, is to contact Anthropic support.